Tomás only cares about two events in his Zoom video app: joining a session and errors. He writes handlers for those two and asks whether he can skip everything else, such as whiteboard and proxy notifications.

He cannot. In the Zoom Video SDK for Windows, events arrive through the `IZoomVideoSDKDelegate` interface, which has 70+ pure virtual methods. The Zoom plugin's video-sdk/windows skill says all of them must be implemented, even when the body is empty:

```cpp
void onProxyDetectComplete() override {}
void onUserWhiteboardShareStatusChanged(IZoomVideoSDKUser*, IZoomVideoSDKWhiteboardHelper*) override {}
```

The interface changes between SDK versions, so a list copied from elsewhere may not match his build. For the complete list, Tomás should open the `zoom_video_sdk_delegate_interface.h` header that belongs to the SDK version he is using.